# Questions and answers: full disks, inbox locks and Claude Code agent teams

**Where do team messages go?**
In a Claude Code agent team, where a lead works with teammates, messages are written to mailbox files under `~/.claude/teams/{team-name}/inboxes/`. A full disk, an unwritable directory, or an inbox lock held too long by another agent can stop Claude Code from creating or updating a file, and then nothing is delivered.

**Why is a teammate still in plan mode after submitting its plan?**
Look for `Failed to write the plan approval request to the lead's inbox — plan not submitted; try again`. The lead never got the plan, and plan mode lasts until a resubmission succeeds.

**What if the lead's answer is the message that failed?**
The error has the form `Failed to write the <message> to <name>'s inbox — nothing was sent` and names the message. It covers a plan approval (the lead's decision approving a teammate's plan), a plan rejection, a shutdown request, and a shutdown rejection.

**Was a tool call approved if its permission request failed?**
No. `The permission request could not be delivered to the team lead (mailbox write failed)` means the request never reached the lead, so no one approved the call.

**Does a missing shutdown confirmation keep the teammate running?**
It does not. With `The confirmation could not be written to team-lead's inbox.`, the shutdown approval has taken effect and the teammate exits. The lead lacks only the confirmation.

**How is an undelivered message recovered?**
Have the sender resend it, because lock contention is transient and a retry clears it. Also verify free disk space and your user's write access to `~/.claude/teams` and its files.